# Reading Struct Tags in the Anthropic Go SDK: A Field Guide

The tags on a request struct in the Anthropic Go SDK reveal what reaches the Claude API when a field keeps its zero value.

| Tag on the field | Found on | At zero value |
| --- | --- | --- |
| `api:"required"`, no `omitzero` | Required primitives (`int64`, `string`) and required `time.Time` | Sent |
| `omitzero` | Maps, slices, string enums such as `Model`, structs other than `time.Time` | Dropped, required or not |
| `json:",omitzero,inline"` | `Of`-prefixed variant fields of a request union | Not the serialized variant |

The word "required" describes the field and triggers no validation, because the SDK doesn't check required body or query fields. In `MessageNewParams`, a forgotten `Model` vanishes from the body, while a forgotten `MaxTokens` is sent as `0`, a value the API can accept and answer with no output.

The third row marks a union, a struct that holds one of several variants. Only one variant field can be non-zero, and it is the one serialized. `param.IsOmitted()` checks whether a field is set. With illustrative types:

```go
type AnimalUnionParam struct {
	OfCat *Cat `json:",omitzero,inline"`
	OfDog *Dog `json:",omitzero,inline"`
}

animal := AnimalUnionParam{
	OfCat: &Cat{
		Name: "Whiskers",
		Owner: PersonParam{
			Address: AddressParam{Street: "3333 Coyote Hill Rd", ZipCode: 0},
		},
	},
}

if address := animal.GetOwner().GetAddress(); address != nil {
	address.ZipCode = 94304
}
```

The last block uses the union's accessor methods, which hand back a pointer when the subproperty is present. After the nil check, writing through that pointer updates the zip code inside the union.